For a review of one disease, a medical writer must gather published papers, unpublished manuscripts posted early, what is known about the proteins that drugs might act on, and which human studies have been registered. She currently keeps four sets of browser tabs open and loses track of where she found what.

The Bio Research plugin for Claude brings those four kinds of lookup into one place. With it, researchers can search biomedical literature via PubMed and preprint servers, access journal articles, explore drug target databases, and browse clinical trial registries, all from one plugin. The writer can search PubMed and preprint servers for the papers and manuscripts, access the journal articles, check the drug target databases for the proteins, and browse the registries for trials. These capabilities ship in a package of 10 MCP server integrations and 6 analysis skills.